**spiffe-helper handles token rotation**

spiffe-helper is the utility that keeps a SPIRE workload supplied with a valid token for Workload Identity Federation with the Claude API. Running as a sidecar, it opens a connection to the SPIRE Agent socket and requests a JWT-SVID, the signed JWT form of a SPIFFE identity, for the audience it is configured with. It saves the result to a file and requests a replacement before the current one expires. Rotation has to be continuous because SPIRE's built-in default lifetime for a JWT-SVID is only 5 minutes.